# Design note: where standing triage guidance goes in Claude Tag

Claude Tag, working in a Slack request channel, can receive lasting guidance in several ways. Our setup uses three of them, each for a different purpose.

**The role goes in channel memory.** A message to `@Claude` that says "remember for this channel" saves the triage role to channel memory. It then governs every person's threads in the channel, not only those of the sender. Since our role describes what to do when someone tags Claude, requesters need to know to include `@Claude` in their posts. We will pin that convention, and adding it to the channel topic would serve equally well.

**The settled answers go in a skills repository.** We want each change to an answer reviewed as a pull request, so the runbook, our document of standing answers, is kept as a skill. A skills repository is a git repository, and an Owner has to register it and attach it to the channel. Once a pull request merges, the update syncs to the organization with no manual step. Drafting isn't restricted to Owners: anyone in the channel can ask Claude to prepare the pull request.

**The boundaries go in Channel instructions.** Tags are not the only trigger for a reply. Claude also reads untagged messages in the channel and responds to some of them on its own. The **Channel instructions** field on the channel's Configure page will therefore list the requests Claude should not touch, written as explicitly as the answers it should give.